The media type bitmask of Zoom Realtime Media Streams (RTMS) assigns a number to each kind of media, and the numbers are combined with bitwise OR. The zoom-rtms skill in the partner-built Zoom plugin of anthropics/knowledge-work-plugins gives the values as Audio = 1, Video = 2, Screen Share = 4, Transcript = 8, Chat = 16 and All = 32. Screen share is separate from video. Audio plus transcript is `1 | 8` = `9`.